**Q: I came across a plugin called eli5 in Anthropic's community plugins repo on GitHub. I'm pretty new to all this. What does it actually give you back, just a simplified paragraph?**

No, the result is more visual than that. The eli5 plugin, found in the GitHub repository anthropics/claude-plugins-community, describes its job as "Explain any topic like I'm 5." Its output is an HTML artifact with big pictures and very few words. The intended reader is someone who knows nothing about the topic, and any topic can be the subject.

One caution applies to the repository itself: anthropics/claude-plugins-community is deprecated and will be archived and then deleted. Plugins installed from that marketplace may stop loading, and its README says to install them again from claude.ai/plugins.